Typesetting a cookbook takes a small design studio about ten weeks. Its developer would like an agent to set up fonts and half-finished layouts in its working environment in week one and pick them up whenever a chapter arrives.

The plan runs past a limit in Claude Managed Agents (beta). That working environment is the sandbox, and sandbox state is kept for 30 days after the sandbox is created. The count starts at creation, so state in a week-one sandbox is past its retention period long before week ten.

The developer should download the layouts she wants to keep well inside the 30 days. Session history follows a separate rule: it is kept until she deletes the session.